**How is "AI Fluency for Scientists (beta)" organized? I'd like to see the outline before I commit three hours.**

This Claude Academy course has six sections, in this order:

1. Lay the groundwork
2. Give AI the context and goals it needs
3. Build good habits for working with AI
4. Learn to work agentically
5. Find the edge of Claude's evolving capabilities
6. Set benchmarks for the progress that matters to you

The sequence begins with planning how you will collaborate and what data you will share. It moves through persistent context and seven working habits, then handing over whole workflows. It finishes with exploring how far AI can go today and building your own benchmark for new models.